A regex pattern of 250 characters is too long for the Claude API's tool search tool, whose regex variant accepts at most 200. An overlong pattern and a malformed regular expression both count as bad search input, and the 200 response labels them with `error_code` `invalid_tool_input`. A search can also fail although its input is fine, when tool search operations go over their rate limit. The code for that case is `too_many_requests`.